Reviewing a draft model before a team meeting, a portfolio manager wants to know which short-term holdings should appear at the top of the asset side and whether anything is missing.

He can compare the draft with the balance sheet template in the initiating-coverage skill, found in the equity-research plugin of Anthropic's anthropics/financial-services repository. Step 6 of its financial modeling task lists five current asset lines and a subtotal:

```
Current Assets:
  Cash & Equivalents
  Accounts Receivable
  Inventory
  Prepaid expenses
  Other current assets
Total Current Assets
```

Cash & Equivalents comes first, followed by Accounts Receivable, Inventory, Prepaid expenses and a catch-all for Other current assets. Those five rows are summed to Total Current Assets for every year in the template, from 2021A through 2029E.